**Nested `.claude/` directories in Claude Code 2.1.178**

Nested `.claude/` directories received new handling in Claude Code 2.1.178. Skills in a nested `.claude/skills` directory load when Claude Code is working on files there. If a nested skill's name clashes with another, it appears as `<dir>:<name>`, so both stay available. When the names of agents, workflows or output styles collide, the one closest to the working directory wins. Project-scope workflow saves target the closest existing `.claude/workflows/`.